The Shortcut plugin for Claude has five main abilities, according to its Claude marketplace listing. It can create and update stories, write and edit docs, plan iterations, track progress toward objectives, and search across the user's Shortcut workspace. The listing gives the aim of these abilities as keeping planning and documentation "in step with the work your team is shipping."